Token counts and run times for a skill's test runs are available only once: they arrive in the notification sent when each subagent finishes, as `total_tokens` and `duration_ms`, and are stored nowhere else. For that reason Claude should handle every notification the moment it comes in rather than collect several first. The values go into the run directory as a file with three fields, `total_tokens`, `duration_ms` and `total_duration_seconds`. That file is `timing.json`, and the rule is Step 3 of the eval workflow in the skill-creator skill from Anthropic's claude-plugins-official repository.